Every Friday, a data analyst called Tomasz runs the same report-building skill in Claude Code. Two things used to bother him: he could not tell what the skill was doing while it ran, and he had to look past rarely used skills to reach the one he runs weekly.

Claude Code 2.1.0 (January 7, 2026) addressed both. It improved skills to show progress while executing, displaying tool uses as they happen, so Tomasz can watch each tool call appear during the run. The same release changed skill suggestions to prioritize skills that were used recently and frequently, which favors a skill he reaches for every week. To see whether his installation includes these two improvements, he runs `claude --version` and looks for 2.1.0 or later.